Fixing a single typo is something a coordinator agent should usually just do itself. To pass it on, the coordinator in a Claude Managed Agents multiagent session (beta) would have to explain the file, the change and the expected reply to an agent that knows nothing of the conversation so far, then wait for an answer to come back. That re-briefing and round-trip accompany each delegation, which is why small single-step tasks count as a poor fit for multiagent sessions.